# What a check run reports about review instructions

Code Review, the Claude Code feature that reviews GitHub pull requests, can take review instructions from files named `REVIEW.md`. A repository may have one at its root and others in subdirectories, and the root file can carry include lines that name further files. The **Claude Code Review** check run can carry messages about these files. Four of those messages, which aren't the complete set, each describe a different amount of instruction reaching the review.

The broadest loss is signaled by the words "were not applied to this review: branch protection could not be confirmed". That review skipped every `REVIEW.md`.

A narrower case reads: "This review applied the repository's review instructions (REVIEW.md) from its default branch, which is not protected against direct pushes." Here the review read the root file only.

A third message concerns links: "they link to a file this pull request modifies, or carry more links than the review checks". It means the review skipped either the root `REVIEW.md` or some subdirectory `REVIEW.md` files, whose number the message gives. Three causes need checking in the skipped file: too many links, a link the review can't parse, and a link to a changed file. When the root file is the one skipped, the files it includes need the same inspection.

The fourth message is "include line(s) in the root REVIEW.md were skipped on this review". The root file itself applied in this case, but the files named by those lines didn't.